The `usage` fields on a Claude Managed Agents dream report its token totals, and they might continue to update for a few seconds after cancellation. A dream is a research-preview job that rebuilds a memory store from past sessions. In-flight work needs a moment to wind down even though the status is already `canceled`. An application that needs the final count polls the dream until `usage` stabilizes.